Adding a beta feature to existing streaming code in the Anthropic Ruby SDK changes how the stream is created and leaves the reading code alone. The text loop and the lookup of final usage carry over, because the beta stream offers the same helpers as the one from `client.messages.stream`. The Claude API request itself gains a `betas:` array, held below in `my_betas`, and is sent with `client.beta.messages.stream`.

```ruby
stream = client.beta.messages.stream(
  model: :"claude-opus-5-6",
  max_tokens: 64000,
  messages: [{ role: "user", content: "Name three constellations" }],
  betas: my_betas
)

stream.text.each { |text| print(text) }
puts stream.accumulated_message.usage.output_tokens
```